Two of Slack's own identifiers locate a channel under another workspace: one like `C0456EFGH` for the channel, beginning with `C` or `G`, and one like `T0123ABCD` for the workspace it is in, beginning with `T`. The Anthropic Terraform provider reports them as `channel_id` and `workspace_id` inside a read-only `slack` block. In the `anthropic_beta_claude_tag_slack_workspace` data source, that block belongs to the `slack_grid_channel` settings level under `sources.guest_policy` and `sources.instructions`.

```
slack_grid_channel
  slack
    channel_id     (String, read-only)
    workspace_id   (String, read-only)
```